A graduate student with a personal Claude Max subscription has been copying charity descriptions from websites into chats so that Claude can compare them. He would rather have Claude look the organizations up itself.

Enabling the Benevity connector gives Claude access to Benevity's nonprofit database, with profiles covering missions, programs, and geographic focus. An individual user turns it on this way:

1. Navigate to Settings > Connectors.
2. Select Browse connectors.
3. Find and select Benevity.
4. Follow the instructions to enable it.

The connector is open to users on paid Claude plans (Pro, Max, Ultra, Team, or Enterprise), so his Max plan qualifies, and he needs no Benevity account.